**I'm writing a short timeline of MCP community groups. What date should I use for when the Security Interest Group was chartered?**

Use 2026-06-13, the date of the initial charter of the Model Context Protocol (MCP) Security Interest Group. A charter is the document that sets out a group's mission, scope, leadership, and operations. For a complete timeline, note that the charter's changelog has one later entry. On 2026-08-26 the group was restructured as a routing group, and a monthly agenda-driven call and digest took the place of biweekly office hours. The June date marks the first version, and the August date marks that restructuring.